**What shapes an unprompted reply**

Graham, a workspace admin at a logistics firm, is asked by a dispatcher why Claude commented on a message nobody addressed to it. He needs to explain what Claude sees and how it chooses.

In Claude Tag, each channel has a **How Claude participates** setting, and the default option is **Respond automatically**. Under it, Claude reads top-level messages and thread replies in a channel it belongs to, whether or not anyone tagged it. It can also stop reading the channel.

For each message, Claude decides what to do from the channel's recent messages, the channel's memory, and any instructions an admin has set or a channel member has asked it to remember. Graham can explain the comment from those inputs, and the dispatcher can shape future replies by asking Claude in the channel to remember an instruction.